**User messages arrive without a UUID**

Code that reads a Claude Agent SDK response stream may find `message.uuid` missing or `undefined` on user messages. In that state the application isn't receiving checkpoint UUIDs, the identifiers that file checkpointing uses to restore files to an earlier point. The cause is an unset option named `replay-user-messages`. Python applications add `extra_args={"replay-user-messages": None}` to their options, and TypeScript applications add `extraArgs: { 'replay-user-messages': null }`.